**A saved position that went stale over a quiet month**

Elena's agent watches for critical outages, which are rare. It saves its place only when an alert arrives, so after weeks of calm the saved place was older than the history the upstream system keeps.

The Model Context Protocol (MCP) Events extension (SEP-3415, created 2026-10-05, status Final) advances the cursor, its opaque stream position, even when nothing happens:

- **Poll:** every response carries `cursor`, including when `events` is empty.
- **Push:** the heartbeat carries `cursor`.
- **Webhook:** each `events/subscribe` refresh response carries `cursor`.

All three values are safe to persist. The webhook value is the same watermark as in delivery payloads and is never ahead of unacknowledged events. For event types that support replay, Elena should save these cursors exactly as she saves one from a delivered event, which keeps her position inside the upstream's retention window.